**What a client reads from each call made by Claude's code**

To run a tool that Claude's code requested, an application needs the arguments, an identifier for the call and the origin of the call. A Claude Cookbook example from November 24, 2025, using the Anthropic Python SDK and `claude-sonnet-4-6`, received all three separately for every call: JSON arguments such as `{"employee_id": "ENG007", "quarter": "Q3"}`, a distinct `toolu_` ID and a caller. Its loop read them this way:

```python
tool_input = block.input
tool_use_id = block.id
caller_type = block.caller["type"]
```

Here `block` is a `tool_use` block. In that run of programmatic tool calling (PTC), each call from the code execution environment produced one.